The Vanguard Advisor Tools connector has a single entry in the Tools part of its Claude marketplace listing:

```
get_model_portfolios
```

No other tool is named there. The connector as a whole is read-only and brings Vanguard's model portfolio data into Claude, drawing only on publicly available US model data.